**How to set up Claude Opus 4.8 for a data-entry task that spans a desktop app and a web portal**

Consider an agent that reads order numbers from a desktop inventory program and enters them in a supplier's website. Computer use, in which the model works from screenshots that you send it, raises four setup choices.

**1. Pick the tools.** Claude Opus 4.8 supports computer use in two forms: the `computer_toolset_20260801` toolset and the `computer_20251124` tool version. Either is a candidate for the desktop program. For the part of the job that happens inside webpages, Claude Opus 4.8 also supports the browser use tool, `browser_toolset_20260801`.

**2. Respect the ceiling.** Computer use on Claude Opus 4.8 works across resolutions, and the maximum is 2576px / 3.75MP. Keep the images that you send within that limit.

**3. Choose a starting resolution.** Internal computer use testing found that 1080p gives a good balance of performance and cost. If the agent's workload is particularly cost-sensitive, 720p and 1366×768 are cheaper options that still perform strongly.

**4. Vary effort too.** The effort parameter trades capability for faster speed and lower cost. Experimenting with its settings can help to tune how Claude Opus 4.8 behaves in a computer use workload, so treat it as a second dial beside resolution.

None of these resolutions is established as ideal for your particular screens. Run the real inventory program and the real portal at each candidate setting, compare the results, and adopt what your own testing supports.